**`client.beta.userProfiles`: `create`, `retrieve`, `update`, `list`, `delete`**

`client.beta.userProfiles` is the beta resource for user profiles in the Anthropic TypeScript SDK. `create` sends POST /v1/user_profiles and `list` sends GET to that path. `retrieve`, `update` and `delete` take a `userProfileID` and send GET, POST and DELETE to /v1/user_profiles/{user_profile_id}. The first comment type below, `BetaUserProfile`, is shared by `create`, `retrieve` and `update`. `client` is the SDK client and `params` holds request parameters.

```ts
client.beta.userProfiles.create({ ...params });                  // -> BetaUserProfile
client.beta.userProfiles.retrieve(userProfileID, { ...params }); // -> BetaUserProfile
client.beta.userProfiles.update(userProfileID, { ...params });   // -> BetaUserProfile
client.beta.userProfiles.list({ ...params });                    // -> BetaUserProfilesPageCursor
client.beta.userProfiles.delete(userProfileID, { ...params });   // -> BetaDeletedUserProfile
```